**Reaching later parts of a failed command's log in Claude Code**

Only the first 30,000 characters of a failed Bash command's output feed the head-and-tail excerpt that Claude receives in Claude Code, so by default an error printed later in a long log falls outside it. Outside cloud sessions, you can widen that window to as many as 150,000 characters by raising the `BASH_MAX_OUTPUT_LENGTH` variable:

```bash
export BASH_MAX_OUTPUT_LENGTH=100000
```

Be aware that `bashOutputMaxChars`, the setting for valid results, takes precedence over this variable whenever both are configured.